Comparing consecutive Claude API request bodies can reveal that a pinned document is rewritten each turn or that a tool appears mid-conversation. It cannot reveal whether anyone intended those changes. On Claude Haiku 5.5 and other preserved-thinking models, such edits invalidate later `thinking` blocks either way, yet intent is known only to the person who owns the request-building code. "Which of these edits is deliberate" is therefore the harness owner's question in a preserved-thinking migration.